A developer adapting Claude for a small consulting firm wants to see what good closing questions look like, since abstract rules leave him guessing.

Anthropic's discernment-nudge skill, in the anthropics/skills GitHub repository, supplies one example for each of its three prompt types. These prompts form the "nudge," a few questions added after an answer to help the user scrutinize it. For a fact or figure, the example is "How do these CPL estimates compare to benchmarks in my specific vertical?" For a reasoning step or assumption, it is "Walk me through why you prioritized webinars over content — what assumptions does that rest on?" For missing context the answer had to guess at, it is "I didn't mention my state — does the security-deposit rule change by jurisdiction?" Each one names something concrete, which is where the skill says the value lies.